To update who serves as IP counsel, which outside firm handles each IP type, how enforcement matters escalate, or the invention committee, a user of Anthropic's ip-legal plugin edits the profile group named People. To update patent families, trademark classes, key marks, the countries where rights are registered, or watch services, the group to edit is Portfolio. Both groups are on the map that Claude presents when the user runs `/ip-legal:customize`, a skill in the claude-for-legal GitHub repository.